Back from two weeks of leave, a developer of a gardening Q&A app on Claude Platform reruns the terminal script that he uses to look at flagged messages. It worked before he left, and now it prints 401.

For a Safety Cases API message read, which is a request to read a flagged message, a 401 error means that the credential is invalid, expired, or revoked. The remedy on any platform is to get a new one. On Claude Platform, the credential in question is an access token for flagged messages, so that is what he requests again.

His shell profile may still export the old token. If `ANTHROPIC_AUTH_TOKEN` holds an old token, it should be unset:

```bash
unset ANTHROPIC_AUTH_TOKEN
```

He then repeats the read with the new access token for flagged messages.